Anthropic's Prompting best practices guide is the resource to consult when reworking a prompt for Claude. It matters for developers who evaluate Claude models through the OpenAI SDK compatibility layer, which lets an official OpenAI SDK send requests to the Claude API after a few code changes. A prompt that went through extensive adjustment is likely well-tuned to OpenAI specifically, so Anthropic suggests considering a revision for Claude with that guide.